Windows Group Policy stores the entire `managedMcpServers` list for Claude Desktop on 3P in a single value limited to 65,535 characters, so every embedded image uses part of that shared space. For this reason a connector's picture is best kept small, and a PNG no larger than 48 by 48 pixels is a good choice. The image, PNG or JPEG, is encoded as a base64 `data:` URI that cannot exceed 4,096 characters. It goes in the `icon` string field of the MCP server's entry.